A courier dispatch agent written in Go has a settings switch: some deployments want long histories summarized, and others want stale route lookups removed. Its developer needs one variable that can hold either instruction for the Claude API.

The Anthropic Go SDK already has that type. In the beta `ContextManagement.Edits` slice, every entry is an `anthropic.BetaContextManagementConfigEditUnionParam`. This is a union, a struct in which setting an `Of...` field to a pointer selects the edit:

```go
var edit anthropic.BetaContextManagementConfigEditUnionParam
if summarize {
    edit.OfCompact20260112 = &anthropic.BetaCompact20260112EditParam{}
} else {
    edit.OfClearToolUses20250919 = &anthropic.BetaClearToolUses20250919EditParam{ /* Trigger, Keep, ClearAtLeast */ }
}
params.ContextManagement = anthropic.BetaContextManagementConfigParam{
    Edits: []anthropic.BetaContextManagementConfigEditUnionParam{edit},
}
```

`OfCompact20260112` is compaction and needs the beta `compact-2026-01-12`. `OfClearToolUses20250919` clears old tool results and needs `context-management-2025-06-27`. The switch therefore has to set `Betas` as well before `params` goes to `client.Beta.Messages.New`.